**Four mistaken beliefs about secrets and custom tools in Claude Managed Agents**

*"If the agent uses an API, its container must hold the key."* It need not. For a non-MCP API or CLI whose key, token or service-account credential you can't or don't want to give to a vault, declare a custom tool and perform the authenticated call in your orchestrator, the process that reads the session's server-sent events (SSE) stream. The key stays out of the container's sight.

*"A vault credential covers every case."* A vault `environment_variable` credential, which shows the agent's shell a placeholder and substitutes the secret at egress, is the first-class choice in cloud environments but has limits. It doesn't fit a client that validates the key's format locally and refuses the placeholder, a secret that must never leave your infrastructure, or a call that needs host-side binaries. Self-hosted sandboxes don't support it yet. The host-side custom tool serves these cases.

*"The tool definition has to include the credentials."* This TypeScript declaration for Linear has none:

```ts
tools: [{ type: 'custom', name: 'linear_graphql', input_schema: { /* query, vars */ } }]
```

The key comes into play on the host. When an allowed `agent.custom_tool_use` with that name appears, the orchestrator runs `linear.request(event.input.query, event.input.vars)`. A `gh` command, a local eval script, or any other job needing host-side auth or binaries follows the same shape.

*"Running tools on my side means exposing an endpoint."* The orchestrator acts as a client. Requests reach it over the SSE stream that it opened with your Anthropic API key, and results leave through `events.send()` under the same key. There is no public endpoint and no unauthenticated listener.